Risk falls from 5 to 3, validation moves from 30 months to 18, and a new checkpoint appears at 16 months. Each change has its own cause. The lower score (5 is very unlikely, 1 very likely) comes from studying known but poorly characterized cells, the shorter timeline from working in liver instead of intestine, and the 16-month checkpoint from adding spatial transcriptomics. These are the mitigations for an enteroendocrine cell project using single-cell RNA-seq (scRNA-seq), a worked example in the risk assessment skill (Skill 2) of Anthropic's bio-research plugin.